In customer-inquiry-intake, a skill in the Claude for Manufacturing plugin, a geometry path labels what shape information arrived for a quote line. Classifying it is only reading the package: nothing is built, and a line is never relabelled to a path it is not. A new revision of a part the plant has run before is `C2`, the path for a drawing, because the drawing is the geometry. The earlier revision's routing and actuals are history for the `quote-build` skill, not a model to adapt or a pricing starting point, since a routing for another revision is superseded.